You brought no certificate of any kind when you deployed your Claude Enterprise MCP tunnel, and its certificate authority (CA) now needs replacing. Confirm this in the configuration first: look for `--register-ca` on the Docker Compose `setup` service, or check that the Helm values contain no `caSecret` and no `serverCertSecret`. With that confirmed, follow "Replace the CA that setup created". A Helm install where one of those values appears belongs to a different procedure.